A developer of a customer-support assistant wrote his own timer so that his Model Context Protocol (MCP) client stops refetching the same tool list and help articles. He also wishes he could tell when a repeated tool call's result has changed.

For the first need, MCP already has caching fields. The protocol revision that was most recent as of the roadmap update of 2026-11-16 added `ttlMs` and `cacheScope` to list results and resource reads, through Specification Enhancement Proposal SEP-2549. Those fields are what to look at before maintaining a private timer. The second need is on the roadmap: the Transports Working Group wants to extend caching to support ETags, which should allow versioning the results of primitives, in particular tool calls. ETag support is a plan rather than a firm commitment and may change or be deferred.